**Alert specification for a service that reads Compliance API local sessions**

This specification covers a service at a Claude Enterprise organization that reads local sessions, the Claude conversations that run on users' machines. The service calls the list route (`GET /v1/compliance/apps/sessions/local`), the retrieve route (the same path plus `/{session_id}`), and the transcript route (plus `/{session_id}/messages`). All three need a Compliance Access Key with the `read:compliance_user_data` scope.

**Alert 1: local sessions unavailable.** Trigger on a 404 with the message `Local sessions are not available.` Any of the three routes returns it when the parent organization does not have local sessions available.

**Alert 2: temporary outage.** Trigger on 503 responses. The three routes return 503 while session listings or captured content are temporarily unavailable.

**Alert 3: possible key problem.** This applies to organizations with customer-managed encryption keys, where local transcripts are encrypted under that key and normally returned as usual. Trigger when the transcript route returns 503 Service Unavailable while list and retrieve calls succeed. That pattern matches a key that cannot be used, for example one that is disabled, revoked, or unreachable. Affected pages fail with 503, and their messages are never marked `not_captured`.

**Alert 4: rate budget.** Track these routes against the shared Compliance API rate limit only. The second request budget belongs to the remote session endpoints.

**Not an alert: brief absence.** The service polls with `updated_at.gte`, which selects sessions whose last inference call is at or after the supplied time and can accompany `created_at` filters without altering order or paging. Sessions and messages become visible after a short processing delay, typically minutes, so a just-started session may be missing without being uncaptured.